Before building a Linux meeting bot for Zoom, a developer needs somewhere to run it, tools to compile it, a few libraries and credentials. The place can be Ubuntu 22+ or CentOS 8/9, though Docker is the recommended choice. Compilation calls for cmake, gcc and g++, and the libraries are GLib 2.0, libcurl and pthread. Credentials come from a Zoom app with a Meeting SDK Client ID and Secret, and the zoom-oauth skill explains generating the JWT token. These are the prerequisites that the Zoom plugin for Claude gives for the Zoom Meeting SDK for Linux.